**Getting an answer about an automated post in a Slack Connect channel**

To have Claude respond to something a Slack workflow, bot or other app posted in a channel shared with another company, a person needs to reply to that post with `@Claude`. The reply gets an answer where Claude is turned on, and Claude has the automated post available as context. A mention written into the automated post itself goes unanswered, because Claude Tag doesn't reply to apps, bots or workflows in Slack Connect channels.